A farmers' market app lets Claude check stall availability. With thinking on, the Python response can mix reasoning, text and action requests, and the developer's hand-written index arithmetic for pairing each request with its answer keeps breaking.

A list comprehension handles it in the Anthropic Python SDK. It walks `response.content` from the Claude API, keeps only `tool_use` blocks (Claude's tool calls), and builds one `tool_result` block for each. The `tool_use_id` field takes the call's `block.id`, which ties the answer to the request.

```python
stall_data = {"open_stalls": 4}

tool_results = [
    {
        "type": "tool_result",
        "tool_use_id": block.id,
        "content": f"Open stalls: {stall_data['open_stalls']}",
    }
    for block in response.content
    if block.type == "tool_use"
]

messages = [
    {"role": "user", "content": "Are any stalls free on Sunday?"},
    {"role": "assistant", "content": response.content},
    {"role": "user", "content": tool_results},
]
```

The list becomes the `content` of a `user` message. The filter applies only to building results: the assistant message before it stays unchanged, because its `thinking` blocks must be passed back.